**What "Cowork (Legacy)" means**

*I went looking for help with Cowork and found guides marked "Legacy". My app still shows Chat and Cowork as two choices. Should I stop using Cowork until I'm upgraded?*

Keep using it. Cowork (Legacy) is the label in Claude's help material for the setup in which chat and Claude Cowork are separate options. Until your account has the unified Claude experience, where the two share a single conversation, you continue to use chat and Cowork separately. The guide "Get started with Cowork (Legacy)" covers starting a Cowork session in that setup. People who manage an organization have their own guide, "Manage Cowork on Team and Enterprise plans (Legacy)".